**Q: Our conversations are long and cached. If the Claude SDK middleware retries a refusal on another model, won't I pay to write the cache all over again?**

You won't. Client-side fallback, the beta SDK middleware that resends a refused Messages API request to the next model in your list, redeems fallback credit on your behalf. Fallback credit is what keeps a cached conversation from being billed as a second cache write when it's retried. With the middleware there's no redemption code for you to add. The retry is still a separate request, charged at the fallback model's prices. Developers who write their own retry, because they call the API over HTTP or need custom logic, work with fallback credit themselves.